The anomaly rules of the payroll-prep skill, part of Anthropic's Small Business plugin, explain why a flag never corrects anything automatically. A missed clock-out has exactly one right answer, and that answer lives with the employee and the owner. A system that fills in 5:00 PM because that is the usual time produces a paycheck that looks normal but is wrong, and nobody catches it because the report shows a clean 8-hour day. The rules put the cost of flagging at ten seconds of the owner's time.